**My agent's context fills up over long runs, and I'd like old content cleared out. How much control does the Claude API give me over when that happens?**

Context Editing is the Claude API feature for clearing content, and you configure it. Clearing is based on thresholds that you set, which determine when content gets cleared. A separate minimum-to-clear setting is available alongside them. One warning applies: Context Editing affects the prompt cache, so account for that when you choose thresholds and the minimum-to-clear value. Check which content gets cleared as well, so that you know what your agent may lose on a long run.